An internal help-desk assistant at a verified organization sends the same 100,000-token operations handbook to Claude Mythos 5.1 with every question. At $10 per million input tokens, the handbook alone costs $1 each time.

Prompt caching fits this repeated content: it is written to a cache and then read back at a lower price. Claude Mythos 5.1 has these rates:

| Operation | Price per million tokens |
| :--- | :--- |
| 5-minute cache write | $12.50 |
| 1-hour cache write | $20 |
| Cache read | $0.25 |

Writing the handbook costs $1.25 with the 5-minute option or $2 with the 1-hour option. Each cache read of those 100,000 tokens costs $0.025. The $0.25 read rate is 2.5% of this model's base input price, and the percentage differs by model. Access to Claude Mythos 5.1 requires verification through one of Anthropic's verification programs.